**Q: My agent uses an MCP server. Must I loosen the sandbox network setting so it can connect? This is self-hosted Claude Managed Agents on Kubernetes.**

No. The connection to an MCP server is made by your Managed Agents server, not by the sandbox, and the same goes for model calls. Both work under all three `egress.mode` values in `cma-values.yaml`: `closed`, `gateway` and `publicInternet`. You can stay on `closed` and keep your MCP servers.

That cuts the other way as well. `egress.mode` limits only the traffic that the sandbox itself sends. It places no limit on model calls or MCP connections, and an agent can still send data through them.